Three project types can be chosen when setting up a new Jira Cloud project through the REST API: `software`, `business` and `service_desk`. The choice goes in `projectTypeKey`, next to `key`, `name`, `projectTemplateKey`, `leadAccountId` and `description`, in the body of `POST /rest/api/3/project`. To see which statuses each issue type has in a project, a client calls the `statuses` path. To see the roles, each pointing to a URL for its members, it calls the `role` path. Anthropic's claude-tag-plugins repository documents these calls in its jira-api skill.

```
GET /rest/api/3/project/{keyOrId}/statuses
GET /rest/api/3/project/{keyOrId}/role
```